**Question:** Does the tool-finding tool in the Claude Cookbook's embeddings recipe need some special built-in type, or do I define it myself? What inputs does it take?

**Answer:** You define it yourself as an ordinary custom tool. In the Python recipe "Tool search with embeddings" (November 24, 2025), `tool_search` has a name, a description and an `input_schema` with two properties:

```python
TOOL_SEARCH_DEFINITION = {
    "name": "tool_search",
    "description": "Search for available tools that can help with a task. Returns tool definitions for matching tools. Use this when you need a tool but don't have it available yet.",
    "input_schema": {
        "type": "object",
        "properties": {
            "query": {
                "type": "string",
                "description": "Natural language description of what kind of tool you need (e.g., 'weather information', 'currency conversion', 'stock prices')",
            },
            "top_k": {
                "type": "number",
                "description": "Number of tools to return (default: 5)",
            },
        },
        "required": ["query"],
    },
}
```

The string `query` is required and describes the kind of tool needed. The number `top_k` is optional and sets how many tools come back, with a default of 5.